The `toolrunner` package in the Anthropic Go SDK creates a `BetaTool`, a value that combines a tool's definition with the handler function that executes it. It has three constructors:

- `NewBetaToolFromJSONSchema` generates the schema from a struct with `jsonschema` tags and is the recommended choice.
- `NewBetaToolFromBytes` takes the JSON schema as bytes.
- `NewBetaTool` takes an explicit `BetaToolInputSchemaParam`.

All three are generic, but the type parameter is inferred from the handler function's signature, so you don't need to write it out.